**Is it safe to run a tool as soon as Claude finishes streaming the call?**

To cut latency, our agent loop on the Claude Messages API executes a tool the moment its call has streamed in. I figured that if Claude got as far as calling a tool, the response was already cleared.

**Answer:** A streamed tool call doesn't mean that the response is cleared. Safety classifiers check a response while it streams, and a refusal can come after a tool call has already arrived. The stop reason shows up only at the end of the stream, so running early can mean acting on a response that is then refused. For any tool that changes something, such as one that writes a file or updates a record, wait for the stop reason and hold off if it is `"refusal"`.